The organization ID folder is the first part of every path in a Google Cloud Storage Case bucket set up with the Claude Console's Terraform file. It's named after your Anthropic organization ID, and it contains the prefixes where Enterprise Frontier Safeguards (beta) delivers Safety Cases (investigation requests) and Safety Notices. To detect new files, call the JSON API's `Objects: list` method on a schedule for these two locations and alert on each new object:

```
<organization ID>/review-cases/
<organization ID>/review-notices/
```